On a small team building a language-practice app, release manager Amara has to decide how the Android build picks up Zoom's video library. One colleague suggests always taking whatever is newest, and she wants to know if that is risky.

The Zoom plugin for Claude advises otherwise. Its Android versioning reference, found in the partner-built section of the GitHub repository anthropics/knowledge-work-plugins, says: "Expect method additions/renames across releases; pin SDK version per release train."

The warning supplies the reason. Methods get added and renamed between Zoom Video SDK releases, so code that calls a method by its old name may not match a later release. Pinning means fixing the build to one exact SDK version. Amara would choose a version for each release train, meaning each line of app releases, and hold it there. The reference itself was based on `v2.5.0 (37500)`.